**Microsoft Foundry deployment types and residency**

Microsoft Foundry sets residency for Claude Desktop on third-party (3P) through the hosting option and deployment type you select when deploying the model. Hosted on Azure offers two types. Global Standard may run inference in any available region, and US Data Zone Standard keeps inference within the United States. Hosted on Anthropic offers Global Standard only. Conversation history is stored on the user's device, and on the remote host for SSH remote sessions.